**Can I read Anthropic's compliance review notices if we access Claude through AWS or Google Cloud, or only through api.anthropic.com?**

Each of those routes has a documented request. List Review Notices is a beta Claude API endpoint, `GET /v1/compliance/review/notices`, that returns the compliance review notices Anthropic has sent to organizations, such as warnings, questions, requests to respond and actions taken. Its request examples cover three hosts:

- Direct: `https://api.anthropic.com/v1/compliance/review/notices`
- Claude Platform on AWS: `https://aws-external-anthropic.$AWS_REGION.api.aws/v1/compliance/review/notices`
- Google Cloud (Anthropic managed): `https://claude.googleapis.com/v1/projects/$ANTHROPIC_GOOGLE_CLOUD_PROJECT/locations/global/claudeOrganization/invoke/v1/compliance/review/notices`

All three URLs end in the same path. What changes is the host, the path prefix on Google Cloud, and the way the request authenticates: a bearer API key on the direct host, AWS SigV4 signing on AWS, and a gcloud access token on Google Cloud.